**Fable 5.2, Mythos 5.2 and the older computer tools**

Both Claude Mythos 5.2 and Claude Fable 5.2 reject `computer_20250124` on every platform, and they reject `computer_20251124` everywhere other than Amazon Bedrock. These are the earlier tools for computer use, Claude's desktop control feature. Wherever computer use is offered, the two models take the computer toolset, and for Claude Fable 5.2 that includes Claude Platform on AWS:

```json
{"type": "computer_toolset_20260801"}
```